**The `@` file reference in Claude Code**

The `@` character, placed directly before a path, references a specific file in a Claude Code prompt. The general form and a concrete example look like this:

```
@path/to/file
@src/auth/login.ts
```

The second line points Claude at the file `login.ts` inside `src/auth`. Claude is able to search a codebase without help, so the reference is most useful when the relevant file is already known.